# Code review: porting a tool search agent from Python to TypeScript

A pull request moves a Claude Agent SDK agent from Python to TypeScript. The agent uses tool search, which loads tool definitions on demand, with one remote MCP server. The original Python options were correct:

```python
options = ClaudeAgentOptions(
    mcp_servers={
        "enterprise-tools": {
            "type": "http",
            "url": "https://tools.example.com/mcp",
        }
    },
    allowed_tools=["mcp__enterprise-tools__*"],
    env={"ENABLE_TOOL_SEARCH": "auto:5"},
)
```

The port copied `env` literally as `env: { ENABLE_TOOL_SEARCH: "auto:5" }` and left the loop unguarded.

**Comment 1: the environment is lost.** Both languages take `ENABLE_TOOL_SEARCH` in the `env` option of `query()`, but they apply it differently. Python merges `env` on top of the inherited environment, so a single entry is enough. TypeScript replaces the subprocess environment with `env`, so the port needs `...process.env` to keep inherited variables.

**Comment 2: error handling was dropped.** The Python version wrapped its `async for` loop in try/except, because a single-shot `query()` raises after yielding an error result. TypeScript throws in the same situation, so the `for await` loop needs try/catch.

**Comment 3: the wildcard is fine.** The pattern `mcp__enterprise-tools__*` pre-approves every tool from that server, in `allowed_tools` for Python and `allowedTools` for TypeScript.

The corrected version:

```typescript
try {
  for await (const message of query({
    prompt: "Find and run the appropriate database query",
    options: {
      mcpServers: {
        "enterprise-tools": { type: "http", url: "https://tools.example.com/mcp" }
      },
      allowedTools: ["mcp__enterprise-tools__*"],
      env: { ...process.env, ENABLE_TOOL_SEARCH: "auto:5" }
    }
  })) {
    if (message.type === "result" && message.subtype === "success") {
      console.log(message.result);
    }
  }
} catch (error) {
  console.log(`Session ended with an error: ${error}`);
}
```